**Why a webhook retry on another worker does no harm**

Claiming a work item is atomic on the server, and a session's sandbox is get-or-create, so the claude-quickstarts Daytona demo does not rely on filtering out repeated webhook deliveries. That matters when several workers run, since a retry may reach a different one and the record of event IDs lives in one process's memory. Within a process, separate "handled" and "in flight" states mean a 503 for a retry arriving while the queue is draining and fresh processing after a delivery that raised. This is the event-ID deduplication in `daytona_webhook.py`.